Availability of Inference hooks, which obtain an allow or deny verdict from an organization's AI security server before inference, is limited to Claude Enterprise organizations. Configuring them requires the `organization:manage` permission, held only by the Owner and Primary owner roles. Claude Platform organizations (API access through the Platform) are out of scope, and the feature is not available on Amazon Bedrock or Google Cloud.